**New spans showed up in our traces after a Vertex SDK upgrade. How do we turn them off?**

We run OpenTelemetry in a TypeScript service and never instrumented our Claude calls on Vertex.

**Answer:** Version 0.21.0 of the Anthropic TypeScript Vertex SDK (2026-10-14) added native OpenTelemetry tracing. If your app registers a global tracer provider, the upgraded SDK creates spans with that provider, and they are exported along with the rest of your traces. Requests also get trace context headers from the global propagator.

There are two ways to disable it. You can pass `openTelemetry: false` to the client, or you can set an environment variable:

```sh
export ANTHROPIC_OPEN_TELEMETRY=false
```